Someone holding one customer complaint may want to see other feedback describing related problems, including feedback that uses different words. With Claude connected to Databricks, the request could be written as "Find feedback that mentions issues like this complaint." Claude can look for patterns and similarities across documents by meaning through Databricks AI Search indexes. The tip for this kind of pattern matching in the Databricks integration is to word the prompt with "find similar" language.